After adding an option to his team's mandatory startup script, a platform engineer named Tomasz sees Claude Code background sessions stop coming up. He set `CLAUDE_CODE_PROCESS_WRAPPER`, the variable that starts Claude Code's own processes through a launcher, to `/opt/corp/launcher --profile cc`, but the script still ends with a bare `exec "$@"`.

The cause is argument order. A launcher's own arguments from that value reach the script first, ahead of the Claude Code command, so `$1` is `--profile` and `$2` is `cc`. The script has to drop those leading arguments, for example with `shift 2`, before it runs `exec "$@"`. Everything after them belongs to Claude Code and must be passed along as it arrived, with nothing reordered, absorbed or added.

This applies to Claude Code v2.1.208 or later. Earlier versions ignore the variable, and so does Claude Code on Windows.